**Q: Is `client_id` worth adding to my managed identity token request? It looks optional, and I like keeping things minimal. This is for Claude API federation on Azure.**

Add it. The parameter `client_id=<IDENTITY_CLIENT_ID>` picks one identity when a resource has several user-assigned managed identities, and Azure recommends always specifying it.

Leaving it out on such a resource goes wrong in one of two ways:

- **System-assigned identity also enabled:** the request silently falls back to that identity. You get a token, but it fails the `oid` match in your Anthropic federation rule, the rule that checks the token's claims.
- **No system-assigned identity:** the request fails outright as soon as a second user-assigned identity is attached.

A request that works without the parameter today can therefore break when someone attaches another identity.